In enterprise managed authorization (auto-connect) for MCP servers, the identity assertions come from one of two parties. The organization's identity provider issues them under IdP-managed auth, written "sso", and Claude issues them under Claude-issued auth, written "claude". The Claude Compliance API feed at GET `/v1/compliance/activities` shows which mode applied in the `managed_auth_mode` field, carried by both the `mcp_server_managed_auth_token_exchanged` and `mcp_server_managed_auth_issuer_registered` activities.